**Q: Some of our Windows machines don't have Git installed. Which shell do hooks use there? And for Claude Desktop tasks, I assumed hooks run inside the VM, so it wouldn't matter.**

It does matter. On a Windows device without Git for Windows, Claude Code runs a hook in PowerShell when the hook sets neither `shell` nor `args`. Hooks in Claude Desktop on 3P tasks run the same way, on the device itself and not in the virtual machine.

A `PreToolUse` or `PermissionRequest` hook written for Bash can then block every tool call that it matches. There are three ways to fix this: install Git for Windows and keep the Bash hook, rewrite the hook in exec form so that it runs without a shell, or set it up properly as a PowerShell hook.